How cached tokens are counted can move a reported Claude cost saving by a few points. One measured migration costed its winner and its old-model baseline from the eval harness's ledger and got -43%. With both priced as the Claude API bills cached tokens, from exact counts at the cache breakpoints, the reduction came to roughly -40%. The comparison was fair both times because the two arms shared an accounting method. That method is the billing basis, and it should be stated for every configuration whose cost is quoted.